`parameterSchema` in the `forward_bugs_to_engineering` action template (a one-click chat operation in the TypeScript email-agent demo of anthropics/claude-agent-sdk-demos) is a JSON schema of `type: "object"` with four properties. `emailId`, `priority` and `affectedFeature` are strings and appear in `required`. `reproducible` is a boolean and is absent from that list, which makes it optional.

```typescript
parameterSchema: {
  type: "object",
  properties: {
    emailId: { type: "string", description: "Bug report email to forward" },
    priority: {
      type: "string",
      description: "Bug priority level",
      enum: ["P0 - Critical", "P1 - High", "P2 - Medium", "P3 - Low"]
    },
    affectedFeature: { type: "string", description: "Which feature/component is affected" },
    reproducible: { type: "boolean", description: "Whether the bug is reproducible" }
  },
  required: ["emailId", "priority", "affectedFeature"]
}
```